**Q: I assume I shouldn't touch the generated files in anthropic-sdk-ruby, because the next code generation run will wipe out my edits. Correct?**

No, that assumption doesn't hold in this repository. The CLAUDE.md contributor guide for anthropic-sdk-ruby, Anthropic's official Ruby SDK for the Claude API, states that generated files are safe to edit. When the code generator produces new output, that output is git-merged with the custom changes already in the files instead of overwriting them. The guide therefore tells contributors to fix things where they live. If your edit and the new generator output collide, the result is just a merge conflict. The same guide still prefers fixing a problem upstream, in the OpenAPI spec or the generator, wherever that is possible.